**The helper never runs and the configuration is reported unusable**

If Claude Desktop on 3P declines to launch the credential helper (the executable that prints the inference token) and informs the user that the configuration can't be used until an entry is corrected, inspect the helper's arguments. An empty string causes this, and so does any entry containing `"`, `%` or a control character. The array to correct is `inferenceCredentialHelperArgs`.